Listing the contents of her Kubernetes clusters, the developer of a wine importer's order assistant finds two similarly named stored credentials in each. She wonders which is left over from the recent swap.

She had replaced the connect token of an MCP tunnel in Claude Enterprise with Helm, creating a new Secret per cluster. One step remains after an Owner revokes the old token: in each cluster that got a new Secret, delete the old Secret. It is the one whose name she recorded from `tunnel.connectTokenSecret` before setting the new name.

This command prints the Secret that each pod reads, which should be the new name only:

```bash
kubectl -n mcp-tunnel get pods -l app.kubernetes.io/instance=mcp-tunnel,app.kubernetes.io/component=gateway \
  -o jsonpath='{..env[?(@.name=="TUNNEL_TOKEN")].valueFrom.secretKeyRef.name}'
```

An install with another install name uses that name in place of `mcp-tunnel`. Where a secrets tool wrote the new token into the existing Secret, that Secret is kept.